**A 400 when a slow tool reports it is still working**

Sana's agent starts video renders that take minutes. It tells Claude the job is still going and delivers the outcome afterward. After she switched models, those requests began failing with HTTP 400.

The pattern is called async tools, and the Claude Models API (`GET /v1/models`) reports support in `capabilities.async_tools`. It covers three things: the `wait_20261101` tool, a `tool_result` whose `status` is `running`, and later results for the same tool call. When `supported` is false, a request that uses any one of them gets a 400 from that model.

```bash
curl -s https://api.anthropic.com/v1/models \
    -H 'anthropic-version: 2026-10-21' \
    -H "Authorization: Bearer $ANTHROPIC_API_KEY" \
  | jq '.data[] | select(.capabilities.async_tools.supported == true) | .id'
```

Sana picks from that output. For a model where the flag is false, dropping only the wait tool is not enough, since a `running` status or a later result also triggers the 400.